**How to pick a valid `budget_tokens` value for Claude extended thinking**

In a Claude API request that uses extended thinking (thinking type `"enabled"`), `budget_tokens` is the fixed number of tokens set aside for reasoning. Work through these steps to arrive at a value that the API accepts. Each error mentioned below arrives as a 400 `invalid_request_error`.

1. **Start at 1,024 or higher.** A lower number fails with `thinking.enabled.budget_tokens: Input should be greater than or equal to 1024`.

2. **Decide whether interleaving applies.** Interleaving lets the model think after tool results. It is requested with the `interleaved-thinking-2025-05-14` beta and works only on some models. The upper limit on the budget depends on it.

3. **Without interleaving in effect, stay below `max_tokens`.** An equal value is already too large. The error begins:

```text
`max_tokens` must be greater than `thinking.budget_tokens`.
```

Either raise `max_tokens` or reduce the budget.

4. **With the interleaved thinking beta, stay within the context window.** A budget larger than the model's context window produces:

```text
`thinking.budget_tokens` should not exceed maximum possible tokens in the context window.
```

Reduce the budget to the size of the context window or less.

5. **Fix the number for the life of the conversation.** The budget value is part of the cached prompt. Sending a different value on a later turn makes the cached messages miss, which shows up as cache hits falling to zero. Choose the budget before the first request and repeat it on every turn that follows.